Claude Cowork and Claude Code run on the same engine under the hood, a point that Austin Lau of Anthropic says many people don't know. More broadly, he explains that the same Claude models power chat, Claude Cowork, Claude Code, Claude Design and every other place Claude appears. These are separate workspaces, used for different types of work.